Discarding old messages after a summary has a side effect beyond a shorter list. With threshold compaction (beta) on the Claude API, messages kept for a running async tool call can go once a later `compaction` block contains a summary and no call was running at it. Before deleting everything ahead of that block, look through it for changes to the tool set. The deletion reverses every `tool_addition` and `tool_removal` block in the dropped messages.